**Is ZDR eligibility all-or-nothing? I've been assuming that one request with `thread` would take the rest of an organization's features down with it.**

That assumption is wrong. Message threads are a beta Messages API feature that keeps a conversation on the server for a short time, so that later requests send only the new messages. The feature itself is not eligible for ZDR (zero data retention). The ineligibility stops there, though: using message threads does not affect an organization's use of other features that are ZDR eligible. An organization can send requests with the `thread` field and the `message-threads-2026-08-12` beta header, and its use of ZDR eligible features carries on as it did before.